Can a request that sends images, defines tools and caches a shared prompt be moved to half-price asynchronous processing on the Claude API? It can, since vision, tools and caching all work there, as do most Messages API features. The answer changes if the request relies on the wait tool or attaches `status` to a `tool_result`. Those two are async tools, and the Message Batches API doesn't let a batch request use them.